"Claude IT Setup for Nonprofits" is an Anthropic webinar, available on demand, that Anthropic describes as a working session. Its audience is whoever administers Claude at a nonprofit organization. That person may be an IT lead, someone in Security, or simply the staffer who ended up holding the admin login.